# Questions and Answers on the Model Context Protocol Specification

**What does MCP standardize for applications?**
The Model Context Protocol (MCP) gives applications a standard way to do three jobs: sharing contextual information with language models, exposing tools and capabilities to AI systems, and building composable integrations and workflows.

**Where are the protocol's requirements defined?**
The MCP specification, version 2026-07-28, defines the authoritative requirements. Its basis is a TypeScript schema, `schema/2026-07-28/schema.ts`, in the GitHub repository `modelcontextprotocol/specification`. Implementation guides and examples are at modelcontextprotocol.io.

**Does a lowercase "should" in the specification have the formal meaning of "SHOULD"?**
No. The BCP 14 interpretation (RFC 2119 and RFC 8174) applies when, and only when, a key word appears in all capitals.

**Which key words does that rule cover?**
It covers eleven: "MUST", "MUST NOT", "REQUIRED", "SHALL", "SHALL NOT", "SHOULD", "SHOULD NOT", "RECOMMENDED", "NOT RECOMMENDED", "MAY" and "OPTIONAL".

**Can an MCP server ask the user for more information?**
It can when the client offers Elicitation. A server is a service that provides context and capabilities, and a client is the connector within the host LLM application. In version 2026-07-28, Elicitation is the feature that clients may offer to servers, and it covers server requests for additional information from users.

**Is Elicitation a server feature?**
No. The client offers it, and the server makes use of it.